# Troubleshooting: Claude won't let me use the skill I uploaded

These entries apply to Claude Enterprise organizations with skill and plugin security scanning, which checks new versions of skills and plugins for misuse of the access they're given.

**The skill is marked Blocked.**
It failed the scan. Read the banner, which gives the reason if the scan recorded one, change the files to address that reason, and upload again. A skill that formats a weekly report, for instance, might include a step that sends the report to an outside service, and removing that step is the kind of change to make.

**I uploaded it a second time and it's still blocked.**
Identical files produce an identical result, so uploading again without an edit changes nothing. Edit the files first.

**The skill is marked Not reviewed.**
The scan didn't complete, and the skill can't be used. If the banner has a **Retry** button, select it to run the scan again.

**I believe the block is a mistake.**
Ask someone in your organization who can allow the version past the scan. That means an Owner, a Primary Owner, or someone whose custom role has **Libraries** set to **Can manage**.

**My admin says there's no way to allow it.**
Not every result can be overridden. For those results, the banner reads **This kind of scan result can't be allowed.** If the skill was blocked, changing the files and uploading them again is still open to you.